`managed-agents-2026-04-01` is the beta header for Claude Managed Agents, and the Files API method `files.list` needs it in order to use `scope_id`. That combination is how a client lists a session's output files, such as the deliverables of a rubric-graded outcome, by passing `scope_id=session.id` once the session is idle. The SDK sets this header automatically on `client.beta.sessions.*` calls, and the `files.list` request with `scope_id` has to carry it as well.